**Decision guide: prebuilt, MCP or custom tools in Claude Managed Agents**

Claude Managed Agents sorts tools into three types by who runs them. These questions point to the right type for a given capability.

**Is the work on files or in a shell?** Use the prebuilt toolset, `agent_toolset_20260401`. Its `bash` tool runs commands in a shell session, `write` puts a file on the local filesystem, and `edit` replaces a string inside a file. The toolset is a static, versioned resource. A change to the underlying tools produces a new toolset version, which is the reason for the `_20260401` suffix, so you know exactly what you are getting. Take the environment into account as well: Anthropic runs these tools on the session's container for `cloud`, while `self_hosted` makes your worker responsible for supplying and running the file and bash tools.

**Does a connected MCP server already expose the capability?** Use `mcp_toolset`. Anthropic's orchestration layer runs these calls, and the toolset grants access per server.

**Should your own application carry out the action?** Define a custom tool. This option puts execution in your code, which handles an exchange of events:

1. The agent emits `agent.custom_tool_use`.
2. Your application inspects `evaluated_permission` on that event.
3. For an allowed call, it runs the tool.
4. It sends the result back as `user.custom_tool_result`.

As an example, an agent that patches source files, uses a capability from an MCP server and looks up a record through your application's code would use one tool type for each task: prebuilt, MCP and custom, in that order.